**Auth server rejects `offline_access` as an unknown scope. I never added it. Where's it coming from?**

It comes from `appendOfflineAccess`, an attribute of the `inferenceGatewayOidc` gateway sign-in object in Claude Desktop on third-party (3P). It defaults to `true`, and in access-token mode (`bearerTokenType` set to `access_token`) it adds `offline_access` to the scopes so that the identity provider returns a refresh token for silent refresh.

An authorization server that rejects the scope as unknown is the only reason to turn it off. After setting it to `false`, add the server's own refresh-token scope to `scopes`:

```json
"appendOfflineAccess": false,
"scopes": "<api-scope> <server-refresh-token-scope>"
```

The parent key is deprecated in favor of `inferenceIdpOidc` but keeps working.